A developer building an internal sales-reporting assistant tries to install a Claude Enterprise MCP tunnel with Helm, and the very first attempt fails. He wants to retry setup and isn't sure whether to remove the broken release.

The release history settles it:

```bash
helm history mcp-tunnel -n mcp-tunnel
```

If the output shows only a failed revision 1, the first install failed, and the fix is to uninstall the release:

```bash
helm uninstall mcp-tunnel -n mcp-tunnel
```

He then installs the chart again. The uninstall keeps the `mcp-tunnel` Secret, which he should leave in place, since it can hold a certificate authority (CA) already on the tunnel that setup keeps.

Uninstalling is for this case only. After a failed upgrade, or in any other case, the release stays installed. An install with another install name uses that name in place of `mcp-tunnel`.